**Consolidating reports across several entities in Excel**

Three financial reports can be produced in consolidating form across multiple entities: an income statement (the P&L), a balance sheet and a trial balance. They are built in Excel, either as a single report or as the full set of three. In the Carta Investors plugin for Claude, this job falls to the skill named `carta-consolidating-financial-reports`.